# Deployment diary: a customer's EFS bucket, restarted once

This illustrative log follows an AWS engineer whose employer buys a Claude-based product from a vendor. The vendor registers the employer's Amazon S3 bucket for Enterprise Frontier Safeguards (EFS).

**09:10.** Read the published copy of the CloudFormation template, `customer-bucket-setup.yaml`. One stack yields a bucket for retained data, transcripts and review files, a KMS key and seven roles for Anthropic. The copy has `o-xxxxxxxxxx` where Anthropic's AWS organization ID goes, so it is reading material. The deployable file is the one the Claude Console produces, and it runs unmodified.

**09:40.** Sent the vendor our AWS account ID, bucket name and region, which it needs before we deploy. `BucketName` will be that same name.

**10:15.** The deploy stopped with an error about `Fn::Select`. The value after `anthropic-storage-` in the stack name differed from the `RoleDigest` parameter, the 20 characters that identify this stack's roles. Nothing was changed. Made the two match and the deploy completed.

**10:50.** Found that the digest itself was computed from a mistyped bucket name. "Test setup" has not passed yet, so the remedy is available: delete the stack and its unused bucket, then deploy again with the correct digest in both places.

**11:30.** Told the vendor the deploy is finished. Pressing "Test setup" is its job, not ours.

**Notes for later.**
- Updates mean rerunning the command with `--parameter-overrides`; an omitted parameter retains its old value even when the file has another.
- From here on, a change to `BucketName`, `OrganizationId` or `UserProfileId` cuts off Anthropic's access to the bucket.
- A stack with any other name cannot take this template and should be left untouched. The template says to contact Anthropic, which for us means the vendor.